# Text, accent, and status colors in Claude Code themes

Claude Code draws its terminal interface from named color tokens. A custom theme, which is a JSON file in `~/.claude/themes/`, maps token names to color values in its `overrides` object, and any token it omits comes from the `base` preset.

## Foreground shades

Ordinary foreground text uses `text`. Where text appears on top of a colored background, as on a status badge, Claude Code uses `inverseText` instead. Two quieter tokens are easy to confuse. `inactive` applies to secondary wording: hints, timestamps, and disabled items. `subtle` applies to faint borders, dividers, and symbols. A timestamp that is hard to read therefore calls for `inactive`, and a divider that vanishes into the background calls for `subtle`.

## Accents

The primary brand accent is `claude`, seen on the spinner and the assistant label. Three further accents each mark a kind of interface element. Autocomplete suggestions and the selection highlight in pickers share `suggestion`. The borders of permission prompts use `permission`. Indicators for memory and `CLAUDE.md` use `remember`.

## Status

Four tokens signal state across messages and indicators:

- `success` covers success messages and passing checks.
- `error` covers error messages and failures.
- `warning` covers warnings and caution messages, and it also colors the auto mode indicator.
- `merged` covers merged pull request status.

A theme touching all three groups might look like this:

```json
{
  "name": "Readable",
  "base": "light",
  "overrides": {
    "inactive": "#555555",
    "subtle": "#999999",
    "suggestion": "ansi:blue",
    "merged": "#7c3aed"
  }
}
```